A graduate student has several old papers from one laboratory and wants to trace how the authors' views shifted across the years, then publish a neutral summary online. Evan Dreyer of the Tahoe Lead Removal Project described doing this with Claude in an Anthropic case study. He said Claude enabled him to conduct almost all of the group's research by analyzing Bell's historical papers on submarine telephone lines. He used Claude's Projects feature to upload multiple papers and to "compare/crosscheck/demonstrate how Bell Labs thinking changed over time." He then used Claude's Artifacts feature to present an objective analysis of that work on the project's website. In his account, Projects served the comparison across documents and Artifacts served the presentation.